**Naming a new vault and tagging it with a user ID (Managed Agents, Ruby SDK)**

A readable label such as `"Alice"` and a key-value pair such as `{external_user_id: "usr_abc123"}` can both be supplied when a credential vault is made in Claude Managed Agents. The label goes in `display_name:`, and the pair goes in the `metadata:` hash. What comes back is a vault with an identifier shaped like `"vlt_01ABC..."`, readable as `vault.id`. The Ruby method that does this is `client.beta.vaults.create`.

```ruby
vault = client.beta.vaults.create(display_name: "Alice",
                                  metadata: {external_user_id: "usr_abc123"})
vault_id = vault.id
```